**Two preconditions for listening to Zoom app events**

To respond to meeting, user or app state changes, a Zoom app has to meet two requirements. First, the event's name has to appear in the `capabilities` array. Second, listeners are attached only after the configuration call that receives that array, `zoomSdk.config()`, has completed successfully. Both rules come from the Zoom Apps SDK events reference in the partner-built Zoom plugin's zoom-apps-sdk skill, which is kept in the anthropics/knowledge-work-plugins GitHub repository.

```javascript
await zoomSdk.config({
  capabilities: ['onAuthorized'],
  version: '0.16'
});

zoomSdk.addEventListener('onAuthorized', (event) => {
  const { code, state } = event;
});
```